Mapping a Claude Messages API citation back to the search result behind it takes one running count across the whole request. Walk through the messages in order and number each `search_result` block from zero, making no distinction between user-supplied and tool-returned blocks. If the opening user message has one pre-fetched result and a later tool result adds another, they are numbered 0 and 1. The citation reports this number as `search_result_index`.